**Lab exercise: complete the agent definition (Claude Managed Agents, Go SDK, beta)**

A learner receives an empty `anthropic.BetaAgentNewParams{}` and three tasks. Solutions follow each task.

*Task 1. Supply the four fields of a minimal coding agent.* They are `Name`, `Model`, `System` and `Tools`, passed to `client.Beta.Agents.New`:

```go
agent, err := client.Beta.Agents.New(ctx, anthropic.BetaAgentNewParams{
    Name:   "Coding Assistant",
    Model:  anthropic.BetaManagedAgentsModelConfigParams{ID: "claude-opus-5-6"},
    System: anthropic.String("You are a helpful coding assistant."),
    Tools: []anthropic.BetaAgentNewParamsToolUnion{{
        OfAgentToolset20260401: &anthropic.BetaManagedAgentsAgentToolset20260401Params{
            Configs: []anthropic.BetaManagedAgentsAgentToolConfigParamsUnion{
                {OfWebFetch: &anthropic.BetaManagedAgentsWebFetchToolConfigParams{Enabled: anthropic.Bool(false)}},
                {OfWebSearch: &anthropic.BetaManagedAgentsWebSearchToolConfigParams{Enabled: anthropic.Bool(false)}},
            },
        },
    }},
})
```

`Name` is a bare string, `System` is wrapped in `anthropic.String`, `Model` is a config struct, and `Tools` is a slice. Each slice element is a union, meaning a struct whose `Of...` fields are the alternatives; you choose one by assigning it a pointer. `OfAgentToolset20260401`, `OfWebFetch` and `OfWebSearch` all work this way, and so do `OfAuto`, `OfBetaManagedAgentsAgent` and `OfEnabled` elsewhere in these params.

*Task 2. The brief says only "a general coding helper". Should either web tool be enabled?* No. An open-ended or general-purpose brief keeps `web_fetch` and `web_search` disabled. `Enabled` becomes true on a tool only when the described work needs the web, and the user is told how to turn it on.

*Task 3. Sort these settings: permission policy, `Title`, web switches, `AsyncTools`, `EnvironmentID`.* The permission policy (in the toolset's `DefaultConfig`, omitted above) and the web switches go inside the toolset in the agent's `Tools`. The other three belong to `anthropic.BetaSessionNewParams`, used when a session starts.